# How to filter the Claude compliance activity feed to key changes and data access

`GET /v1/compliance/activities` in the Claude API's Compliance API lists activities for the authenticated tenant, meaning the caller's parent organization or, if the organization has no parent, the organization itself. More than 700 activity types exist, and the optional `activity_types[]` query parameter takes an array of the ones to return.

**1. Select the key events.** `api_key_created` is logged when a new API key is created. Admin API keys have three types of their own: `admin_api_key_created`, `admin_api_key_deleted` and `admin_api_key_updated`. The last one covers a rename as well as activation or deactivation.

**2. Select the access events.** `anthropic_access` records that an Anthropic employee accessed customer data under a permitted access reason. For exports, `audit_log_export_started` marks the start of an audit log export, and `audit_log_export_accessed` marks access to or download of the export file through a signed URL. `ccr_agent_proxy_network_events_listed` records access to a Claude Code network activity export for a given hour.

**3. Collect the values.** In Python, the query parameters look like this:

```python
params = {
    "activity_types[]": [
        "api_key_created",
        "admin_api_key_created",
        "admin_api_key_deleted",
        "admin_api_key_updated",
        "anthropic_access",
        "audit_log_export_started",
        "audit_log_export_accessed",
        "ccr_agent_proxy_network_events_listed",
    ],
}
```

**4. Leave out the exclusion filter.** `activity_types[]` cannot be combined with `exclude_activity_types[]` in one request.

**5. Parse per type.** Each activity type returns additional fields, which the response `data` schema lists, so a parser should not expect all eight types to have the same shape.